**My notes have two different November 2024 dates for PDF support on Claude Sonnet 3.5. Did I write one down wrong? And wasn't something else released alongside it?**

Both dates are probably correct, because the rollout had two steps. On November 1, 2024, the Claude API added PDF support for the new Claude Sonnet 3.5 only. On November 13, 2024, PDF support was extended to all Claude Sonnet 3.5 models.

The other November 1 release was token counting, which let you determine the total number of tokens in a Message before sending it to Claude. Both features appeared again on December 17, 2024, when PDF support and the Token counting API became available without a beta header.